Two generations of code live inside a currency conversion chatbot. Newer modules return exchange rates to the model one way and a legacy module does it another way, and a cleanup script is about to remove every `name` key before a Claude test with the OpenAI SDK.

The script should treat the two roles separately in the OpenAI SDK compatibility layer for the Claude API. A `tool` role message has full support for string content, `text` parts, and `tool_call_id`; its `name` is ignored. A `function` role message fully supports string content, and its `name` is required even though the value is ignored.

```python
{"role": "tool", "tool_call_id": call_id, "content": "1 EUR = 160 JPY"}
{"role": "function", "name": "get_rate", "content": "1 EUR = 160 JPY"}
```

Here `call_id` holds the ID of the tool call being answered. The key can go from `tool` messages and must stay on `function` messages.